**Q: Can I put my analysis of the client's claims into the call entry, so everything's in one place? I'm using `/client-comms-log`.**

That isn't what the log is for. The `/client-comms-log` skill, part of the legal-clinic plugin in Anthropic's claude-for-legal repository, does not store substantive legal analysis. Its documentation places that material in the intake, memo and status files. The log is described as a communication record: "facts of contact, not legal strategy." An entry therefore covers things like the date, direction, medium, who took part, a two-to-four-sentence summary of what happened, and action items. Your assessment of the claims belongs in one of those other case files.